A recipe app asks Claude whether each dish is vegetarian and expects "yes" or "no". The developer allowed only a handful of output tokens on the Claude API request, and some responses come back with no text at all.

The cause is how `max_tokens`, the cap on one response, is counted. Thinking, the reasoning a model does before it answers, counts toward that cap, and many Claude models think by default. A tiny cap can be used up before any text appears. The developer should raise `max_tokens` to leave room for thinking, even though the visible answer is one word. A higher cap is not billed as such, because the app pays for the tokens generated and not for the cap. To reduce spend, the developer can lower the effort parameter, which governs how much the model thinks and usually generates fewer tokens at lower levels.